The Code of Conduct of the GitHub repository anthropics/claude-code-playground has a scope with two parts. It applies within all community spaces, and it also applies when an individual is officially representing the community in public spaces. Three examples of such representation are given: using an official e-mail address, posting via an official social media account, and acting as an appointed representative at an online or offline event.